**Questions and answers: the prefix check outside ordinary Messages calls**

*What is being checked?*
On models with preserved thinking, such as `claude-opus-5-6` and `claude-haiku-5-5`, a thinking block records what came before it. The prefix check compares that record with the request you send. It looks at content, not at sessions or users.

*Counting tokens generates no reply. Can it still fail the check?*
Yes. On the Claude API, token counting can return the 400 error that Messages returns, which includes the sentence "The block is bound to a different conversation." Repeating the call cannot help while the history still holds what your code changed.

*Does counting need its own header to change that behavior?*
No. Token counting on the Claude API accepts `prefix_mismatch_behavior` under `anthropic-beta: thinking-binding-controls-2026-08-01`, the beta header that Messages requests use. The value `"drop_block"` drops the invalid blocks. The API does not store the setting between requests, so send it each time.

*What does `"error"` do in Message Batches?*
A batch item that sets `prefix_mismatch_behavior` to `"error"` ends with the result `errored` when any of its thinking blocks fails the prefix check. Look for the failure in that item's outcome.

*An item came back `errored`, or a count returned the 400 error. What should I compare?*
Compare the request's `system`, `tools` and earlier `messages` with the conversation as it stood when the block was produced. If those match, check whether a thinking block was left out, moved or put back. Deleting only the block that the error names is not enough.